**Q: I've run plenty of sale processes. How granular is the milestone list in the deal-tracker skill from Anthropic's investment-banking plugin?**

The deal-tracker skill's table in anthropics/financial-services has 18 milestones. In order, they are engagement letter signed, CIM/teaser drafted, buyer list approved, teaser distributed, NDA execution, CIM distributed, IOI deadline, IOIs received/reviewed, shortlist selected, management meetings, data room opened, final bid deadline, bids received/reviewed, exclusivity granted, confirmatory diligence, purchase agreement signed, regulatory approval, and close. CIM stands for Confidential Information Memorandum and IOI for indication of interest. Each bidding round gets two rows, one for the deadline and one for receipt and review, and the milestones are tracked per deal.